**policy-diff handoff to gap-surfacer**

The policy-diff skill, invoked as `/regulatory-legal:policy-diff`, belongs to the regulatory-legal plugin in Anthropic's claude-for-legal GitHub repository. It compares a regulatory change with an organization's indexed policy library and rates each requirement's gap as None, Partial or Full. Partial means the policy addresses part of the requirement but not all of it; Full means the policy contradicts the requirement or doesn't address it. The skill then hands its results to another skill, gap-surfacer. In that handoff, every Partial or Full gap becomes a tracked item with an owner and a deadline.